How much extra should a developer budget to get more thorough legal writing from Claude Opus 5.6? Anthropic's tests put the added expense at 15–25 percent on legal and research tasks, with responses running 25–35 percent longer, and legal work did come out more complete. The change behind those numbers was a system prompt passage opening "Do not set yourself a word, page or item target," known as the full-detail text. It is advised only where output is too terse, not for every prompt.